A developer building a tutoring app for chemistry students stores each conversation and replays it to Claude Opus 5.6 on every turn, reasoning included. She wonders whether the Claude API looks at that replayed history at all, or simply accepts whatever arrives.

It does look. Claude Opus 5.6 is a model with preserved thinking, and every request that sends thinking blocks back to such a model gets a prefix check. A thinking block holds the reasoning Claude produced on a turn. Its prefix is the content that came before it: the `system` prompt, the `tools` definitions, and every earlier message. That prefix is what the check compares. For the tutoring app, the reasoning from a student's third question is tied to the system prompt, the tools, and all messages ahead of it, so she should resend those exactly as they were.